# Troubleshooting: Claude's Web Fetch Tool Does Not Retrieve a Page

**Symptom:** The web fetch tool is enabled on a Claude API request, but a particular page is not fetched or its content is missing.

**Cause 1: The URL exists only in Claude's own output.** As a guard against data exfiltration, Claude can fetch only URLs that have previously shown up in the conversation through one of three routes: a user message, a client-side tool result, or an earlier web search or web fetch result. An address that Claude wrote by itself does not qualify. *Fix:* supply the URL in a user message.

**Cause 2: The URL looks like it holds a credential.** Addresses that appear to contain an API key, a password or a similar secret cannot be fetched. The exception is when that same credential appears in the system prompt or in the text of a user message.

**Cause 3: A configured restriction applies.** Check the tool definition. The `allowed_domains` parameter confines fetching to listed domains, `max_uses` caps how many fetches happen in a turn, and `url_sources` can exclude client-side tool results as a source of URLs.

**Cause 4: The site is rendered with JavaScript.** Web fetch currently has no support for dynamically rendered websites. *Fix:* consider the browser use tool for pages that need JavaScript rendering, clicking or form filling. It is a client tool, so your application drives the browser and hands page text or screenshots back to Claude as tool results.

**Cause 5: The fetch is waiting on your client tool.** If Claude called web fetch in the same group of parallel calls as one of your client tools, the response arrives with `stop_reason: "tool_use"` before the fetch has run. *Fix:* send back the client `tool_result` blocks, and the API then performs the fetch.